Steadybit is a plugin listed in the Claude marketplace, at claude.com/marketplace/plugins/steadybit. Its listing describes four things that it lets users do in Steadybit: explore their systems, assess service reliability, design and run chaos experiments, and explain experiment runs. The listing's own wording is "Explore your systems, assess service reliability, design and run chaos experiments, and explain experiment runs in Steadybit."